**Sentry project endpoints**

Sentry's project endpoints start from two paths, according to the `sentry-api` skill reference in Anthropic's claude-tag-plugins repository:

```
GET            /api/0/projects/
GET/PUT/DELETE /api/0/projects/{org}/{project}/
```

The first lists all projects the token can access across organizations. The second handles one project, named by organization and project slug, and its PUT body can include `name`, `slug`, `platform`, `subjectPrefix` and `resolveAge`. Beneath it sit `keys/` (client DSNs, GET and POST), `environments/`, `releases/`, `filters/` (inbound data filters) and `users/` (users seen in error events, with a `query` on email, id, ip or username).